`disableConfigDeprecationWarnings` is a boolean managed-configuration key for Claude Desktop on 3P (third-party mode), available since version 1.40609.0. Its name in the app is "Hide configuration deprecation warnings". Turning it on hides the in-app warning that appears when the configuration uses a deprecated field. The key does not silence everything: a final reminder still shows during the 24 hours before the cut-off.

```json
{ "disableConfigDeprecationWarnings": true }
```